**Which settings file wins in a TypeScript Agent SDK app**

Suppose `~/.claude/settings.json` and `.claude/settings.json` disagree about a key and both files are loaded. For most settings the project file, `.claude/settings.json`, wins, because user settings rank lowest. If `.claude/settings.local.json` is loaded too, its value beats both. This local, project, user ranking is the settings precedence of the TypeScript Agent SDK. The call below loads all three files, so the ranking applies:

```typescript
import { query } from "@anthropic-ai/claude-agent-sdk";

const result = query({
  prompt: "Run CI checks",
  options: { settingSources: ["user", "project", "local"] }
});
```